To keep things small, Yuki is building a stripped-down container image for the HTTPS proxy that her Claude Code runners and sessions connect to. She is deciding whether the bundle of CA certificates can be dropped along with everything else.

It has to stay. The self-hosted Agent Proxy verifies both the Anthropic API and the hosts that sessions call, and it does so with the trusted certificates of the machine it runs on. A minimal container image must therefore include CA certificates.

The proxy also honors the `SSL_CERT_FILE` and `SSL_CERT_DIR` environment variables, which Yuki can set if she keeps certificates in a location of her own. Should her sessions later call a host that uses a private CA, a pod gets that CA through the image's trust store.